`minItems` and `maxItems` are optional number fields in the multi-select enum schemas that SEP-1330, a Model Context Protocol (MCP) proposal created 2025-08-11, defined for elicitation. `minItems` is the minimum number of items the user is to choose and `maxItems` is the maximum. Both `UntitledMultiSelectEnumSchema` and `TitledMultiSelectEnumSchema` declare them in TypeScript the same way:

```typescript
minItems?: number; // Minimum number of items to choose
maxItems?: number; // Maximum number of items to choose
```

The proposal has Final status and serves as a historical record; the current specification is the authority.